**The logged address is cluster DNS, but the node may be answering**

Seeing the cluster DNS address after `refusing to start: this pod can still reach` doesn't rule out a node-level server, because NodeLocal DNSCache can respond at that address as well. When a node's DNS server is what a self-hosted Claude Managed Agents sandbox on Kubernetes reaches, switch that server off: NodeLocal DNSCache, or LocalDNS on Azure Kubernetes Service (AKS). Afterward, if `cma-values.yaml` contains a `gke.dns` value, bring it in line with the new setup.